A follow-up question that triggers no new search can still carry costs from an earlier one. Picture a user asking Claude about a product launch, then asking for a shorter summary. The results gathered for the first question are charged as input tokens in the second turn. The same happens within one turn: as Claude runs more searches, the results it already has are counted as input. This is how the Claude API bills results from the web search tool, beyond its per-search fee.